**My Compliance API key worked before and now gets 401. Is that transient?**

*Our job against the Claude Compliance API began failing with 401 Unauthorized. I figured backoff would ride it out.*

Backoff won't fix a 401, because the trouble is the key itself. There are three possible causes: the key isn't recognized, it has been deactivated, or it has expired. Re-enable the key or replace it, and only then send the request again.

Keep this case apart from 403 Forbidden in your handler. A 403 calls for a key that carries a missing scope, or for the right key type, while a 401 means the key you sent isn't accepted at all. Neither belongs in an automatic retry loop.